**How many long breaks can a session take before the 5-minute cache turns into the expensive choice?**

On Claude Sonnet 5.5 the penalty was clear once 10% of turns were preceded by a long pause (6 to 32 minutes, enough for a 5-minute prompt cache entry to expire). In Anthropic's triage-job measurement of September 24, 2026, the 5-minute setting then cost 54% more than the 1-hour setting on average, from 36% to 73% more across three runs.

With 5% of turns paused, the average gap was just 5%, within run-to-run variation. Don't read that as a safe zone: the randomly chosen pauses in that draw fell on small prefixes, where there was little to rewrite.